**Q: How do I get my GitHub repo into a Claude Managed Agents session from Java?**

You mount it as a session resource. Claude Managed Agents attaches a GitHub repository at the moment you create the session, through the Java SDK's beta call `client.beta().sessions().create(...)`. The repository description goes on the session's create params, next to the agent ID and the environment ID:

```java
var session = client.beta().sessions().create(SessionCreateParams.builder()
    .agent(agent.id())
    .environmentId(environment.id())
    .addResource(BetaManagedAgentsGitHubRepositoryResourceParams.builder()
        .url("https://github.com/org/repo")
        .mountPath("/workspace/repo")
        .authorizationToken("ghp_your_github_token")
        .build())
    .build());
```

Here `agent` and `environment` are objects you created earlier. The agent must already exist before the session does; it is persistent, so create it once and reuse its ID for each new session that mounts a repository.